The brand and the integrations that a user has already connected to an Enrich Labs account are what the company's AI marketing agent works with when Claude calls on it. That agent, which plans and executes growth marketing across connected channels from a single chat, is Helena. Claude reaches it through the marketplace plugin called Helena by Enrich Labs.